Someone who wants to learn which ads and posts already work in a given market can find a plugin for that task in the Claude marketplace. It operates in read-only mode, and it has one stated prerequisite: a Hermoso account, which costs nothing to start. The plugin is named Hermoso Ad Research, and its listing says it applies to any market.